**The smallest body that sends an organization invite**

Inviting a person without assigning any RBAC groups takes just an address and a role. Sent to the Claude API's Create Invite endpoint at `/v1/organizations/invites`, this two-field JSON is a complete body, with the optional `rbac_group_ids` array left out:

```json
{
  "email": "user@example.com",
  "role": "user"
}
```

The value chosen for `role` must suit the organization. A Claude Enterprise organization takes `user` or `managed` (the latter needs both `write:members` and `write:rbac_groups`), and a Console or API organization takes `user`, `developer`, `billing` or `claude_code_user`. Assigning `admin` through the API is not possible.